**Q: Every paid Claude plan has the same five-hour limit and nothing else, right?**

That picture is incomplete. Most paid Claude plans have two limits: a session limit that resets every five hours and a weekly limit. Ultra is the exception on the session side. The Ultra plan has a weekly limit, but verified Ultra accounts don't have a five-hour limit. Max and Ultra plans also carry a separate weekly limit for Fable. On Pro, Max, and Ultra, usage credits (pay-as-you-go billing at standard API rates) let you continue past whichever of these included limits applies to your plan once you have used it up.